**`verify_token` in the sample `AuthSystem`**

`verify_token` is the method of the sample `AuthSystem` class, in Anthropic's guide "Scaling agentic coding across your organization", that checks a JWT (JSON Web Token). It decodes the token with the secret key and HS256. For an expired or invalid token it returns a result dictionary instead of raising, with the error "Token expired" or "Invalid token".

```python
try:
    payload = jwt.decode(token, self.secret_key, algorithms=['HS256'])
    return {
        'valid': True,
        'user_id': payload['user_id'],
        'type': payload['type']
    }
except jwt.ExpiredSignatureError:
    return {'valid': False, 'error': 'Token expired'}
except jwt.InvalidTokenError:
    return {'valid': False, 'error': 'Invalid token'}
```